The coaching agent in a fitness app used to hand diet questions to a nutrition agent. Product managers decided that the coach should answer alone, so a developer cut the `subagents` lines from the Terraform file and applied. The coach can still delegate.

With the Anthropic Terraform provider, removing a setting from an agent's `multiagent_20261001` object does not switch it off. When `subagents`, `workflows` or `advisor` disappears from the configuration, the Claude Managed Agents agent holds on to the value it has. Switching one off means keeping the setting and writing `disabled = {}` inside it. On the coach's `anthropic_beta_agent` resource, which calls a beta API, the fix is:

```hcl
multiagent = {
  multiagent_20261001 = {
    subagents = { disabled = {} }
  }
}
```

The same form works for the other settings, for example `workflows = { disabled = {} }`.